Lucia writes product descriptions for an online furniture shop. She has tried five versions of her instructions to Claude, and none feels shaped to the job. She wants help producing a prompt built for this particular task instead of starting from a blank page again.

Anthropic's Prompt Generator tool addresses that need. Anthropic introduced it on May 10, 2024 to help users create prompts tailored to specific tasks. A prompt is the text of instructions given to Claude, and Lucia's furniture descriptions are the kind of defined task for which the tool helps create a customized one. The date and purpose appear in the evaluation questions of the Claude Cookbook guide "Retrieval augmented generation", published July 2, 2024, so they describe the tool as the Claude documentation presented it at that time.